Anthropic supplies the tool definitions and you supply the browser. Under that division of work, Claude decides which page to open, what to read, and where to click, and your application performs every one of those calls with its own browser automation. Nothing is executed on Anthropic's side. Claude Platform calls this kind of tool an Anthropic-defined client toolset, and the one for webpages is the browser use tool (`browser_toolset_20260801`).